**Decision guide: does zoom-video-sdk-flutter fit the task?**

`zoom-video-sdk-flutter` is a skill inside the partner-built Zoom plugin for Claude, published in the anthropics/knowledge-work-plugins repository on GitHub. Four questions help decide whether it applies.

**Is the app written in Flutter, with its own video experience?** The skill targets Flutter apps that use the Zoom Video SDK for custom real-time video sessions. Its coverage runs from the `flutter_zoom_videosdk` package to event-driven architecture, handling of the session lifecycle and patterns for mobile platform integration.

**Is the goal a custom session or a Zoom Meeting?** The skill separates the two: sessions in the Video SDK are custom sessions and are not Zoom Meetings. For an embedded or managed Zoom meeting flow, the plugin's README lists the `/build-zoom-meeting-app` workflow.

**Does the request match the trigger phrases?** The skill's header marks it as not user-invocable and lists six triggers:

```yaml
user-invocable: false
triggers:
  - video sdk flutter
  - zoom flutter video sdk
  - flutter video session
  - flutter_zoom_videosdk
  - zoom custom video flutter
  - flutter live transcription zoom
```

**Does a feature or enum name differ from what was expected?** The skill warns that feature support and enum names (the names of fixed sets of values in the SDK) can drift by version, either of the Flutter wrapper or of the native SDK. It ships two troubleshooting documents on such mismatches, `troubleshooting/version-drift.md` and `troubleshooting/deprecated-and-contradictions.md`.

For neighboring topics, the skill lists `zoom-video-sdk`, `zoom-oauth` and `zoom-general` as related skills.